A manufacturer's engineers already reach Claude through Amazon Bedrock, and a sister team uses Microsoft Foundry. They are building a tool that diagnoses machine faults from sensor logs, and they worry that step-by-step reasoning before an answer would force a move to Anthropic's own API.

No move is needed. Thinking, the feature that lets Claude reason through a problem before it answers, is available for all models through the Messages API on these platforms:

- Amazon Bedrock
- Amazon Bedrock (bedrock-runtime)
- Claude Models on Google Cloud (Google managed)
- Microsoft Foundry

Each team stays where it is and sends Messages API requests. Thinking is on by default in the Messages API, and on a model where it is off by default, the request sets the `thinking` field to turn it on. Tasks with several steps, such as debugging and analysis, gain the most from it.